`stop_reason: "refusal"` is the value that the Claude API returns on a response when the model declines a request. It belongs to the refusals and fallback feature, where fallback means getting an answer from a different model after the first one declines. A refusal from one model rarely settles the matter, because another model can usually answer the same request. Code that sees this stop reason can therefore treat it as a signal to try elsewhere.